**We maintain an MCP SDK. If a feature is removed from the spec, do we have to rip it out of our next release?**

No. Removal from the Model Context Protocol (MCP) specification does not oblige an SDK to drop the feature from its releases. When your SDK stops shipping the feature is governed by the SDK's own revision-support policy.

Keep one related rule in mind: a Removed feature has been deleted from `draft` and will be absent from the next Current revision, and implementations targeting that next Current revision must not depend on it. So the feature may continue to appear in your releases for as long as your revision-support policy provides, but anything that targets that next Current revision cannot rely on it.